`audit-xls` is a skill in the Model Builder plugin for Claude that audits a spreadsheet for formula accuracy, errors and common mistakes. Its scope can be a selected range, a single sheet or the entire model. The audit includes integrity checks for financial models, such as whether the balance sheet balances, which the plugin's listing abbreviates as "BS balance".